A podcast show-notes tool once ran on Claude Sonnet 3.5 and Claude Haiku 3.5. Its developer is filling in an archive page about those days and has linked one Anthropic document, assuming that nothing else covers the 3.5 models.

Two Anthropic documents cover them. One is the Claude Haiku 3.5 and Sonnet 3.5 System Card, which holds detailed documentation of both models. It is a PDF on Anthropic's www-cdn host, and the address does not contain the model names:

https://www-cdn.anthropic.com/c7822cdc35ad788ec87e14b3a9d45010f1f86c38.pdf

The other is the Claude 3 Model Card at https://www.anthropic.com/claude-3-model-card. Its title mentions only Claude 3, so it is easy to skip, but it documents the Claude 3 models and includes the latest 3.5 addendum. The archive page should link both, with a label on the PDF link so readers know what it is.